"Why did this one go to billing?" asks the support lead at a cloud photo backup service, pointing at a message about missing albums. The developer has no answer. The current sorter outputs a label and nothing more, so nobody can tell whether it made a mistake or noticed something real.

Many traditional ML models are like this and offer little insight into how they reach decisions. A need for explanations is one of the indicators for using Claude in ticket routing. Claude can give a short explanation of each classification, which helps the team trust the automation and adjust it when needed.

The developer builds the classifier on the Claude API and asks in the prompt for a brief explanation alongside the category. If the explanation points to the customer's lapsed storage plan, billing makes sense. If the explanation is off, the lead knows what to adjust.